**Someone told me the Claude Console logs every OAuth client authentication failure. Can I rely on that for all three `auth.claude.com` POST endpoints?**

Only for two of them. Your OAuth app's **Client authentication history** in the Claude Console says which check failed when the pushed authorization request (PAR) or token endpoint returns `invalid_client`. At those endpoints, the error means the client ID is unknown or the client assertion failed a claims check. The client assertion is the short-lived JWT that your identity provider signs for your back end.

The history doesn't record the revocation endpoint. An `invalid_client` there means `auth.claude.com` couldn't authenticate your app, and you compare the assertion with the required client assertion claims yourself. Claude Platform OAuth is in beta, so this behavior can change.